The "Connection Limits" table in the Zoom plugin's WebSocket guide, part of Anthropic's knowledge-work-plugins repository, leaves two limits without a fixed number. For connection timeout it says "Varies (implement keep-alive)", where keep-alive means maintaining the connection with periodic pings. For message size it states no figure and says "Check Zoom docs for current limits".